`data_refreshed_at`, a timestamp, is one of four top-level fields in a raw response from `GET /v1/organizations/analytics/usage` in the Usage and Cost Analytics API (beta). The others are `data` with the rows, the boolean `has_more`, and `next_page`, a token like `page_V2mQ4dkt9HcbX3pLr...`. A row contains `starting_at`, `ending_at`, `group` and `usage`. Inside `group`, dimensions that the query didn't group by are `null`, as `workspace_id`, `api_key_id` and `actor` are in a query grouped by model.